**The SSRF guard in validate-plugins**

The `validate-plugins` action in anthropics/claude-plugins-community, which runs CI checks on Claude plugin marketplace repositories, includes an SSRF guard. Before any clone, the URL's host is checked against the `allowed-hosts` input. That input defaults to `github.com gitlab.com bitbucket.org`. Bare IP addresses are always rejected.